Anthropic CLI 2.5.0, the `ant` release of 2026-11-02, added generally available (GA) methods for three areas: analytics, spend limits and RBAC (role-based access control). Its second feature concerned piped commands, where the CLI became able to fill RBAC and spend limit request IDs from piped output.